# Claude Mythos Preview and the request to stop thinking

Some Claude models can answer with no up-front thinking when a Claude API request sets the `thinking` type to an off value. Claude Mythos Preview cannot. It always thinks, and a request containing `"thinking": {"type": "disabled"}` returns a 400 `invalid_request_error` with this text:

```text
"thinking.type.disabled" is not supported for this model. Thinking defaults to adaptive mode when not specified; use "thinking.type.enabled" with "budget_tokens" for extended thinking.
```

The first sentence is the refusal. The second describes two modes that remain. Adaptive thinking applies whenever the request does not specify `thinking`. Extended thinking is requested with the type `"enabled"` together with `budget_tokens`. Neither mode turns thinking off.

A developer who sent `"disabled"` should therefore remove the `thinking` parameter and lower the effort level, which is set in `output_config.effort`. The relevant part of the request becomes:

```json
{"output_config": {"effort": "low"}}
```

The value `"between_tools"` offers no way around the refusal, because only Claude Sonnet 5.5 accepts it.

A similar message exists for a model that always thinks, and it opens with the same sentence:

```text
"thinking.type.disabled" is not supported for this model. Use "thinking.type.adaptive" and to minimize thinking, set "output_config.effort" to "low".
```

The two differ only after the first period. The Claude Mythos Preview version is the one that mentions the adaptive default, `"thinking.type.enabled"` and `"budget_tokens"`. Code that sorts errors by their text has to read past the opening sentence to separate them. The remedy overlaps, though: in both cases, leave out `thinking` and lower effort.